The owner of a food truck takes cash at the window, runs cards, pays suppliers from a bank account, sends invoices for catering jobs and holds a little crypto on an exchange. He wants one set of books for all of it, and he wants Claude to be able to look at them.

Orla, found at orla.finance, is a bookkeeping service built for this kind of spread. By its own description, it keeps the books for people and small businesses whose money lives in more than one place: banks, cards, cash, crypto wallets and exchanges, invoices out and bills in. Orla offers a connector in the Claude marketplace that opens those books to Claude for reading and light bookkeeping. He does not need a paid plan to try it, because a free Orla account is enough to connect.